Re-enabling an Anthropic telemetry destination that the API has disabled calls for the Console or the API. Running `terraform apply -replace` is another way to end up with an enabled destination, but that command removes the old destination before creating its replacement, and export stops if the API refuses the replacement. These are the options because the Anthropic Terraform provider does not change a destination's `state` attribute.